Drivers ask a parking app's agent for open spaces near a stadium. The agent gets availability from a garage operator's MCP server, an outside service that exposes tools to agents. Lookups normally finish in seconds, but when the operator's system hangs, the driver waits minutes for any reply.

On self-hosted Claude Managed Agents, the wait is set by `limits.mcp_call_timeout` (`CMA_LIMITS__MCP_CALL_TIMEOUT`), which is how long one MCP tool call can run before the server gives it up. The default is `4m`, longer than a driver circling the block will tolerate. A shorter value such as `30s` in the server's YAML settings file makes the server abandon a hung lookup sooner. Because this is a server setting, choose a value that suits the slowest MCP tool that agents there call. On Docker Compose, restart and check for `healthy`:

```bash
docker compose restart cma-server
docker compose ps cma-server
```